**Session-scoped scheduled tasks in Claude Code**

Session-scoped scheduled tasks are a Claude Code feature that has Claude re-run a prompt automatically on an interval inside one session. You set them up with the `/loop` command or with the cron scheduling tools. Typical jobs include polling a deployment until it finishes, babysitting a pull request, checking back on a build that takes a long time, and leaving yourself a one-time reminder to do something later in the same session.